Lena's team has its own conventions for commits and pull requests, written down in the project's CLAUDE.md. She would like those to be the only workflow guidance Claude Code works from, and she has been adding lines that tell Claude to disregard its default approach to git.

Claude Code's system prompt includes built-in commit and PR workflow instructions, and since version 2.1.69 (March 5, 2026) they can be removed. That release added two controls:

- the `includeGitInstructions` setting
- the `CLAUDE_CODE_DISABLE_GIT_INSTRUCTIONS` environment variable

Either one serves to take the built-in commit and PR workflow instructions out of Claude's system prompt. Lena can use the setting if she manages Claude Code through its settings, or the environment variable if she prefers to control it from the environment in which Claude Code starts.